Imagine two keys for the same service, one limited to the few operations an agent performs and one with far wider rights. In Claude Managed Agents (beta), the limited key is the one to store, because the agent can do anything its key allows and a broader key makes unexpected behavior more damaging. The agent never sees the value, yet it can still use all the permissions behind it. This holds for any API key saved in a vault as an `environment_variable` credential.